**The message mentions three problems, the code only one**

An entry whose `error` text describes three faults still holds a single code, that of the first fault, so the full picture comes from the text. If that code is new to the reader, its position settles the meaning: on a `plugin_errors` entry it marks a plugin that synchronization would skip. On a warning it means validation saw no reason to skip, and in `manifest_error_code` it means the content could not be validated. This is how `error_code` works in Claude Enterprise Plugins API marketplace validation reports.